An older MCP tunnel release that Anthropic signed passes the cosign signature check too, so a passing check can't tell you that you picked the intended release. The registry is therefore the wrong place to look up the chart version or the chart, gateway, and client digests, which all begin with `sha256:`. For a Claude Enterprise tunnel, read them from the MCP tunnel releases page, which also supplies a replacement `--certificate-identity-regexp` value should the signing identity change.